An online shop selling guitars and amplifiers has pages of material for its support assistant: warranty terms, shipping zones, a string gauge chart and rules for handling off-topic questions. The developer plans to load all of it into the system prompt, reasoning that instructions should sit apart from whatever shoppers type.

The instinct is understandable, but Claude works best with a different layout. On the Claude API, the bulk of the prompt content belongs inside the first `User` turn of the conversation. There is only one exception: role prompting, the text that tells Claude who it is, which goes in the system prompt.

For the guitar shop, the system prompt holds a short role, such as a friendly and knowledgeable assistant for the store. The warranty terms, shipping zones, gauge chart and handling rules all move to the first `User` turn.